A tabletop game publisher has a house style guide, a card template and a checking script that its backend copies into every Claude request. The developer would prefer to package this material once and refer to it afterward. A custom Skill does that: it is your own Agent Skill, a directory with a `SKILL.md` instruction file plus optional scripts and reference files.

To use a custom Skill on the Claude API, you create and upload it through the Skills API, which lives at the `/v1/skills` endpoints. After the upload, the backend handles it exactly as it would one of Anthropic's pre-built Skills. Each Messages API request lists the Skill's `type` and `skill_id` in `container.skills` and includes the code execution tool, which supplies the container where the Skill runs. Claude then loads the style guidance when a request matches the Skill's description.